# Reference card: creating and consuming a tool runner, by language

A tool runner is an iterable, available in beta in most Anthropic SDKs, that yields Claude's messages. Between messages it executes any tool that Claude requested and sends the result back. The card covers Java, PHP, Ruby and Rust.

| Language | Create the runner | Consume it |
|---|---|---|
| Java | `client.beta().messages().toolRunner(...)` | `for (BetaMessage message : runner)` |
| PHP | `$client->beta->messages->toolRunner(...)` | `foreach ($runner as $message)` |
| Ruby | `client.beta.messages.tool_runner(...)` | `runner.each_message do \|message\| ... end` |
| Rust | No tool runner exists | Write the manual loop |

**The path always includes beta.** In all three supported rows, the call goes from the client to the beta namespace and then to messages. Java and PHP spell the method `toolRunner`, and Ruby spells it `tool_runner`.

**Iteration follows local habit.** Java's runner has the type `BetaToolRunner` and works in an enhanced `for` loop. PHP uses an ordinary `foreach`. Ruby passes a block to `each_message`.

**Ruby arguments in full.** The call takes `model`, `max_tokens`, `tools` and `messages`. Tools are objects created with `.new`, not class names. Here `GetWeather` and `CalculateSum` are `Anthropic::BaseTool` subclasses, and the model is Claude Opus 5.6:

```ruby
runner = client.beta.messages.tool_runner(
  model: Anthropic::Model::CLAUDE_OPUS_5_6,
  max_tokens: 1024,
  tools: [GetWeather.new, CalculateSum.new],
  messages: [{role: "user", content: "What's 15 + 27?"}]
)
```

To print Claude's words, filter `message.content` with `block.is_a?(Anthropic::Beta::BetaTextBlock)` and read `block.text`.

**The Rust row.** A Rust application cannot follow the pattern of the other rows, since its SDK lacks the helper. It uses the manual loop, in which the application handles tool calls and tool results on its own.